An ERP lists a plant's vendors, yet it does not say which are approved for what. A Microsoft 365 connector can read documents, yet it cannot tell which of them serves as the template. Because of these two limits, connecting those systems does not remove the matching requests during setup of the Claude for Manufacturing plugin. The approved supplier list and anything in Microsoft 365 are both marked "Never skipped" in the Step 2 document intake rules of its `onboarding` skill.